**Haven't run any benchmarks yet. What model ID should go in my first Claude config?**

Put `claude-opus-5-6` there. That is Claude Opus 5.6, the recommended starting point for most workloads when you're unsure which Claude model to use. It is built for complex projects, such as long-running agentic coding and knowledge work. In the Anthropic Python SDK the request looks like this:

```python
import anthropic

client = anthropic.Anthropic()
message = client.messages.create(
    model="claude-opus-5-6",
    max_tokens=1024,
    messages=[{"role": "user", "content": "Hello, Claude"}],
)
print(message.content)
```

One caveat applies before you commit: if your organization uses zero data retention, check the data retention requirements before choosing Claude Opus 5.6.